A solutions architect evaluating marketing automation keeps hearing that the model is only one piece. He wants to know what a vendor actually builds around it so that real jobs get done in a client's systems.

Gradial's execution harness, the software its team built around Claude, is laid out in Anthropic's case study on the company. It includes an orchestration engine that decomposes marketing jobs into subtasks and routes them to the best model. A knowledge graph stores each customer's brand and workflow context. Integration connectors and skills link to enterprise marketing systems. Governance layers check every output. Gradial deploys Claude inside this harness, both directly and through different cloud providers, to execute the operational work between a marketing brief and a live campaign.